An owner who asks to log a call while the CRM holds no contacts or deals should get a question rather than new records. The model reply is: "Your CRM has no contacts or deals yet — it looks brand new. I can keep this call log in the spreadsheet CRM until it is populated (on HubSpot, I can also start its own setup). Which?" That wording is the Good example for an empty portal in the gotchas reference of `crm-autopilot`, a skill in Anthropic's small-business plugin.